When a service that attributes requests to end customers on Claude Models on Google Cloud (Google managed) moves to another language, the name that creates the SDK client changes. A Rust service uses `vertex::Client`, a Ruby one `Anthropic::VertexClient`, and a PHP one `Anthropic\Vertex\Client`. Java relies on `VertexBackend`, Go on `vertex.WithGoogleAuth()`, and C# on `AnthropicVertexClient`. Each fills the role of `AnthropicVertex`, and the latest version is the one to use with user profiles.